An `access_denied` result is what a developer's app gets back from some failed approvals in Linked billing, the Claude API beta in which a customer's Claude organization pays for the app's usage. One trigger is **Cancel**: the person clicks it on the approval page, no connection is made, and the error arrives when the browser returns. Another is a person who has no organization that they can link and who goes back to the app. These two triggers aren't the full list, so the error alone doesn't prove that either one happened.